**I remember that headless runs with no permission callback deny tools without any denial event. Is that still true?**

The missing event applied only before Claude Code v2.1.223, which didn't emit `SDKPermissionDeniedMessage` in runs without a callback. Now a bare `-p` run, or a TypeScript Agent SDK `query()` that sets neither `canUseTool` nor `permissionPromptToolName`, behaves as follows. Any tool call that would have prompted is denied, unless a `PermissionRequest` hook allows it. The `permission_denied` system event reports those denials, plus the ones Claude Code decides on its own.

Two limits remain. The event skips denials decided on the `PreToolUse` hook path, and it is best-effort, so `permission_denials` on the result message is the authoritative record.